**I have `AWS_REGION` and `AWS_PROFILE` exported, and even `AWS_BEARER_TOKEN_BEDROCK`. Shouldn't the `ant` CLI figure out that I want Bedrock?**

No. In `ant`, the Claude Platform CLI, none of those three variables selects Amazon Bedrock on its own. AWS machines commonly set them for other tools, so the CLI doesn't treat them as a request to switch. Exactly two things select Bedrock: the `ANTHROPIC_BEDROCK_REGION` environment variable and the `--bedrock-region` flag.

```sh
export ANTHROPIC_BEDROCK_REGION=us-east-1
```

Once Bedrock is selected, `AWS_PROFILE` and `AWS_BEARER_TOKEN_BEDROCK` do matter for authentication: the profile can supply the credentials that sign requests, and the bearer token, when set, is sent instead of a signature. `ant auth status` shows whether Bedrock or some higher-precedence credential is in use.